**Q: What exact sentence does the ip-legal takedown skill use for the good-faith part of a notice?**

For the good-faith belief statement, one of the six elements that 17 U.S.C. §512(c)(3)(A) requires in a DMCA takedown notice, the takedown skill in the ip-legal plugin (anthropics/claude-for-legal) adapts the statute's wording into the first person:

"I have a good faith belief that use of the copyrighted material described above is not authorized by the copyright owner, its agent, or the law."

It appears as the fifth element when send mode (`/ip-legal:takedown --send`) drafts the notice. It is a separate statement from the sixth element, the accuracy and authority statement, which is the one sworn under penalty of perjury.